**What does Claude Opus 4.7 need for screen control, and where does it run?**

*Inherited a service pinned to Opus 4.7. Adding computer use. Requirements?*

Computer use, meaning screenshot, mouse and keyboard control of a desktop, is in beta on Claude Opus 4.7. The model supports it only through the `computer_20251124` tool version, and every request needs the `computer-use-2025-11-24` beta header. In the Python or TypeScript SDK, pass that value through `betas` and use the beta namespace.

Opus 4.7 is listed on the Claude API, Claude Models on Google Cloud (Anthropic managed and Google managed), Microsoft Foundry (hosted on Anthropic), Amazon Bedrock, Amazon Bedrock (bedrock-runtime) and Claude Platform on AWS. The one platform without it is Microsoft Foundry (hosted on Azure), where the only beta model for computer use is Claude Haiku 4.5.